**What each question about a workflow run costs to answer**

Questions about a dynamic workflow run in Claude Managed Agents (beta) fall into tiers by price. A run is started from a workflow that the agent writes, and it spreads work over phases and threads, each thread having its own event stream.

The first tier is routine monitoring. How far along is the run, how did it end, and what did it cost? All three can be answered without ever seeing the workflow.

The second tier is diagnosis that takes no paid turn, and it is where an investigation begins. The phases are in `workflow_run.created`. A thread's opening input is an `agent.thread_message_received` event on the stream of that thread. When the workflow defined the thread's agent, the prompt it wrote is the `system` on the thread's `agent`. These reads answer how the job was split and what each thread was told at the start.

The third tier is the workflow text, priced at one paid turn in the session that ran it. After the work is done, and with approval from whoever owns the session, send this `user.message`:

```text
Print the workflow that you started the run with, word for word, in one code block. Do not start another run.
```

What comes back is the agent's own copy, so its phase names need checking against that run's `workflow_run.created`, where names stop at 64 characters.

Repeating the work is not a fourth tier. A new run has a new workflow, so it cannot reveal the one that the earlier run used.